**Testing an Agent Proxy secret reference**

A secret reference (`secret:<id>`) points a claude.ai credential at a value kept by Claude Code's self-hosted Agent Proxy. To test one that holds a bearer token for `api.example.com`, choose a read-only path that answers 401 without the token. Start a new session on one of your runners and send this prompt, replacing `<path>`:

```text
Run curl -sS -o /dev/null -w '%{http_code}\n' https://api.example.com/<path> and tell me what it prints.
```

A 200 confirms that the token works. A 401 calls for three checks: the stored value, its `Bearer ` prefix, and the connector's **Allowed websites** field.